After an update in December 2026, a data team at a retailer reaches its token cap in Claude Desktop sooner than the operations lead expects. Their tasks are long and often hand work to subagents, the helper agents that Claude runs during a task.

The key to review is `inferenceMaxTokensPerWindow`, the managed configuration key for the maximum tokens per window. Claude Desktop v19.9903.0 (2026-12-10) changed what it counts. From that release, it counted all output of each model call while Claude is working, and the calls that subagents make were included.

The operations lead asks the administrator to check the value of `inferenceMaxTokensPerWindow` against this way of counting. If the number was picked before v19.9903.0, the administrator can adjust it with subagent output in mind.